**Q: We've been burned before by journal entries that weren't ready for our ERP. What does the TRES plugin check in the pre-sync report?**

For the ERP Pre-Sync report (`PRE_SYNC_JOURNAL`), the `tres-report-analyzer` playbook in the TRES Finance plugin for Claude Code covers two tabs. On the Chart of Accounts Summary tab, it tells Claude to list all accounts with their debit and credit totals and verify that debits equal credits.

On the `raw_data` tab, Claude is to break down Configuration Status into Ready, Missing Account, Missing Fiat Value and other statuses, list every transaction marked "Missing Account", and count transactions without fiat values. It also looks for duplicate journal entries, defined as the same TX Hash appearing multiple times with the same account.